Anthropic's terms of service are the terms under which one healthcare plugin, bundling skills for payer, provider, pharma and general engineering work, is made available. Anyone checking the licensing of the anthropics/healthcare GitHub repository finds those terms named in its README. The plugin they apply to is Claude for Healthcare, installed as `healthcare@healthcare`.